**Q: Someone mentioned `drop_block` as a way out of Claude's thinking signature error. Can I use it on Claude Sonnet 5.5 with thinking turned off?**

Not in that mode. `prefix_mismatch_behavior: "drop_block"` is one way to recover from the Claude API 400 `Invalid signature in thinking block ... bound to a different conversation`, which comes from replaying edited history with thinking blocks. It works only with thinking on, and it does not work with `between_tools`, the setting that turns thinking off on Claude Sonnet 5.5.

Use strip-and-retry there. Remove the thinking block the error names and every thinking block after it, keep text and tool calls, and resend. If the history has `role: "system"` messages or two same-role messages in a row, remove all thinking blocks. Keep the transcript append-only from then on.